**I've always bought prepaid credits for the Claude API. Where do I top up on Claude Platform on AWS, and where do I cap spending?**

Prepaid credits aren't how this platform charges. Claude Platform on AWS bills usage through AWS Marketplace, and the billing unit is the Claude Consumption Unit.

Spend limits live elsewhere. Although billing goes through AWS, you set those limits in the Claude Console, which you reach by signing in from the **Claude Platform on AWS** service page in the AWS Console. If you still run an older Anthropic organization during a migration, it keeps its current billing separately.